**Q: I've been building evals for a while, and I'm curious whether a model judge notices bad code when the surrounding explanation is fine. Is there a real example with Claude as the judge?**

There is one in the recorded run of the Claude Cookbook's Retrieval Augmented Generation (RAG) guide from July 2, 2024, where Claude 3.5 Sonnet graded the pipeline's answers against reference answers. The question was about how to specify the API key.

The generated answer had the concept right: use an environment variable, or provide the key directly when creating the client. Its Python example was accurate too. The TypeScript example, however, used OpenAI's SDK syntax instead of Anthropic's. Claude 3.5 Sonnet reasoned that incorrect SDK usage could be very misleading for developers and marked the answer incorrect overall.